Anthropic's Enterprise AI Transformation Guide for Life Sciences treats the gap between companies' appetite for AI and their readiness to adopt it as no surprise. One reason it gives is the stakes, which it says are higher in life sciences than almost anywhere else, because patient safety and scientific integrity depend on getting it right.